**Our Claude Code plugin marketplace lives in a private repo. Shouldn't the built-in GitHub Actions token be enough to install from it in a workflow?**

Not if the marketplace is in another repository. The default workflow token can access the workflow's own repository and nothing else, so a private marketplace in a different repository calls for a personal access token or an app token.

In any CI/CD environment, configure a git credential helper before you install plugins from private repositories. On GitHub Actions that takes two steps, in this order: export a token that has read access to the marketplace repository as `GH_TOKEN`, then run:

```bash
gh auth setup-git
```

Place both steps ahead of your `claude plugin marketplace add` and `claude plugin install` commands.